**Can a "Restricted" role override a more generous one?**

*In other systems I've run, a deny beats an allow. On Claude Enterprise, can I put someone in a group with a locked-down custom role to take away what their other role gives?*

That won't work for role permissions. Across multiple custom roles, permissions are additive: a member in several groups gets the union of everything their roles grant. If any role grants a feature, the member has it, and one role can't remove a permission granted by another.

Mobile app restrictions are the exception. If any one of a member's custom roles restricts the Claude Mobile apps, that restriction applies to the member.